**Where the openshell-policy reference gets its protocol definitions**

A Python gRPC client in the openshell-policy reference is generated from NVIDIA OpenShell's protocol definitions, so the anthropics/claude-quickstarts repository keeps its own copy of them. Four files were taken from the `proto` directory of OpenShell's `v0.1.2` tag with no changes, and they come under the Apache License 2.0. Both the files and the `LICENSE` file that accompanies them live in this directory:

```
managed-agents/self-hosted-sandboxes/openshell-policy/third_party/openshell/
```